**An agent that only reads should hold a key that only reads**

When an agent on Claude Managed Agents (beta) needs to view records at some service, a key that can also change them lets the agent change them. Permissions are narrowed at the issuing service, to what the agent needs. A related gap appears when sandbox code trades a stored secret for a token: the token arrives unredacted. Perform that exchange yourself, outside the sandbox, and put the resulting third-party token in the vault.